The technical lead for a content management system has just installed it for a single customer. She finds that the setup wizard still loads and that the signup flow built for hosting many customers still answers requests.

The Default Attack Surface Reduction stage in the Claude Security plugin calls this wrong-mode code: code for a mode the install is not in. Its examples are multi-tenant signup and activation paths on a single-tenant install, and installer and setup UI still reachable after installation.

Claude is told to check two neighboring patterns as well. One is experimental or complex code reachable without explicit enablement, especially cryptographic parsing and verification of attacker-supplied material. The other is legacy client protocols that ship enabled but that no default workflow uses. All three are forms of code reachable in the default configuration but unused by default functionality.